For a renovation company's progress reports, Mateus sends the "before" photo to Claude in one request and the "after" photo in another, then compares the two descriptions by hand. He can drop that workaround. Claude accepts multiple images at once in a prompt and reasons over them together, as the Claude Cookbook's vision best-practices notebook (May 8, 2024) demonstrates with the Python SDK and `claude-opus-5-5`. In the Messages API, each picture becomes its own `image` content block inside the same `user` message, and a single `text` block with the question follows them. Mateus puts both kitchen photos in one message and asks about the pair directly.

```python
import base64
from anthropic import Anthropic

client = Anthropic()

def image_block(path):
    with open(path, "rb") as f:
        data = base64.b64encode(f.read()).decode("utf-8")
    return {"type": "image", "source": {"type": "base64", "media_type": "image/jpeg", "data": data}}

message_list = [
    {
        "role": "user",
        "content": [
            image_block("kitchen_before.jpg"),
            image_block("kitchen_after.jpg"),
            {"type": "text", "text": "What changed between the first photo and the second?"},
        ],
    }
]
response = client.messages.create(model="claude-opus-5-5", max_tokens=2048, messages=message_list)
```